A product manager at a retail software startup is debating with her team whether to add AI features first or to clean up their data first. The history of Triple Whale, told in Anthropic's case study, shows one company's order of work. Triple Whale started by building a consolidated data platform, with proprietary pixel technology that captures comprehensive customer journey data. Next it optimized that architecture for AI applications. With that foundation in place it developed MOI AI, where MOI stands for Metrics, Optimization, and Intelligence. MOI AI then evolved into Triple Whale's suite of Claude-powered agents. In that sequence the unified data came first, and the case study credits it with enabling the AI work that followed.